The course quiz and the completion badge are two elements of "AI Fluency for pK–12 Educators", a course on Claude Academy. Both appear at the end of the course outline, after the lesson "Closure and enrichment". The entry "Course Quiz" is listed first, and "Completion badge" is the last item shown. They accompany the course's 10 lessons, which include "The 4D Framework" and "Ethics & responsible AI use".